**Stopping one sandbox from gaining access to other sessions**

When each Claude Managed Agents (beta) session gets its own self-hosted sandbox, whatever credential sits in the worker's environment is exposed to the agent's commands. A credential valid for the whole environment would expose every session through a single sandbox. The in-sandbox worker does not need one, as it authenticates with the secret on its claimed work item. The variable to withhold from the sandbox is `ANTHROPIC_ENVIRONMENT_KEY`, the environment key.